# Five Workspace Actions That Claude Platform Won't Allow, and What to Do Instead

Some operations on Claude Platform workspaces (the subdivisions of an organization that hold members, keys, and limits) are unavailable by design. The table pairs each one with its rule and the available route.

| Attempt | Rule | Route |
| --- | --- | --- |
| Rename the default workspace | Update Workspace accepts its ID but rejects a new name. Archiving and deleting it are also impossible. | Create an additional workspace if you need a different name. |
| Create a workspace past the maximum | The request returns a `400` error with the message `Workspace limit reached`. The default maximum is 1,000 per organization. | Contact your account team for more. |
| Assign Workspace Billing to a member | This role can't be granted manually. | It comes with the organization billing role, in all workspaces. |
| Create a key in the Claude Code workspace | The Claude Console has no manual key creation there. | The member signs in to Claude Code with a Console account, is added automatically, and receives a per-user key. |
| Add a service account with Workspace Admin alone | The organization role matters too. | An organization admin does it, or an organization developer who is Workspace Admin in that workspace. |

Three details help when applying the table. The count toward 1,000 leaves out archived workspaces and the default workspace. Workspace Billing, which lets a member view workspace billing information, is one of two inherited roles. The other is Workspace Admin, which organization admins hold everywhere and which covers workspace settings and members. Finally, service accounts are added at `platform.claude.com/keys/service-accounts` with **Add to workspace**, found in the account's menu or on its own page. Filtering that list by workspace shows which accounts a workspace already has.